Designing the schema is unnecessary for certain Claude API tools, yet running the calls is still the application's duty. Anthropic has set what the tool is called, what its schema looks like and how Claude uses it, and it offers reference implementations to start from. The developer's harness, meaning the program that handles Claude's tool calls, does the actual executing. Tools with this arrangement are the client-side Anthropic-provided tools, such as bash and text editor.